On an older desktop at a neighborhood cinema, the script that drafts showtime announcements with the Claude API fails to authenticate, and nothing on screen mentions the login name. The developer is puzzled, because his default sign-in works when he types commands by hand.

The machine runs a version of Anthropic's `ant` CLI earlier than 2.17.0, and the script sets `ANTHROPIC_PROFILE` to a profile (a saved login) that was never created there. Those versions skip a nonexistent profile with no note, and they don't try the active profile either. With no API key, auth token, federation or platform settings present, the request goes out with no credential at all.

He compares the name against `ant profile list`, then corrects it or creates the profile with `ant auth login --profile <name>`. From `ant` 2.17.0 the same mistake is an error, unless `ANTHROPIC_API_KEY` or `ANTHROPIC_AUTH_TOKEN` is set.